**`tini` in the MCP Inspector image**

`tini` is the entrypoint of the MCP Inspector Docker image, `ghcr.io/modelcontextprotocol/inspector`. It has two jobs there. It forwards signals, and it reaps the processes left behind by stdio servers launched with `npx` (a stdio server is a Model Context Protocol server that the Inspector spawns as a process). Since `tini` already covers this work, `docker run --init` is unnecessary. Add `--init` in one case only: when the image's entrypoint is overridden.